A new rule for reviewing hand-written code in the Anthropic SDK for Go has one proper home: under the heading "This repository's own rules". Everything outside that heading is written by a generator, so an edit to any other part has to be made in the generator instead. The document organized this way tells reviewers what to raise as "Important", as well as functional bugs, and what to leave unreported. It is `REVIEW.md`, in the anthropics/anthropic-sdk-go repository on GitHub.